A Career Action Tracker is a forward-looking planning document that Claude can create from a resume and target job postings. It can include a side-by-side gap analysis of the target roles, skill-building projects with timelines, semester-by-semester milestones, a networking strategy, a learning roadmap and local resources. Claude formats it to be dense and scannable for weekly review. In Claude Academy's example for a UC Berkeley student, the tracker listed 5 projects and ran from Spring 2025 to graduation in May 2027.